# Reading Drill: Predict What Each `model` Value Does

Each value below is passed as `model` when creating an agent (a saved configuration) in Claude Managed Agents, which is in beta. Decide what it means before reading the explanation. The field takes either a plain string or a config object whose keys are `id`, `speed`, `effort` and `inference_geo`.

**1.** `"claude-opus-5-6"`

This is the shorthand. It names the model and runs it at `standard` speed.

**2.** `{id: "claude-opus-5-6", effort: "high"}`

The object form is used here to set effort. Five levels exist: `low`, `medium`, `high`, `xhigh` and `max`.

**3.** `{id: "claude-opus-5-6", effort: {type: "high"}}`

This selects the same level as value 2. Managed Agents accepts the level as a bare string or inside an object under `type`.

**4.** `{id: "claude-opus-5-6", inference_geo: "us"}`

The third setting controls the geography that serves the agent's model requests. Its values are `"us"` and `"global"`.

**5.** `{id: "claude-opus-5-5", speed: "fast"}`

Fast mode is requested on Claude Opus 5.5. Managed Agents supports that on two platforms: the Claude API and Claude Models on Google Cloud (Anthropic managed).

**6.** An object that names Claude Opus 5 and sets `speed: "fast"`

The answer depends on the platform. For Claude Opus 5, Managed Agents offers fast mode on the Claude API only.

**7.** An object that names Opus 4.7 or Opus 4.8 and sets `speed: "fast"`

The result is an error. Fast mode has been removed from both of these models.

The platform rules in values 5 and 6 describe Managed Agents; fast mode for Messages API requests is covered by separate rules.